**`speed` and `usage.speed` in the Anthropic PHP SDK**

The `speed` parameter and the `usage.speed` field were both added to Messages in version 0.59.0 of the Anthropic PHP SDK (`anthropics/anthropic-sdk-php`), released on 2026-10-15. `speed` is a parameter of Messages, while `usage.speed` is a field located under `usage`. The two arrived together in that one release.